**Q: I want to inspect the shell commands Claude runs through the Python Agent SDK. Which fields does that tool call contain?**

Shell commands go through the built-in `Bash` tool, whose input has four keys. `command`, the string to execute, is the only required one. `timeout` is optional and measured in milliseconds, not seconds. `description` is an optional clear, concise summary of 5-10 words. `run_in_background` is an optional boolean that runs the command in the background when true. The Python SDK doesn't export this schema as a type, so work with it as a dict.

```python
{
    "command": "ls -la",
    "timeout": 30000,
    "description": "List all files in the current directory",
    "run_in_background": False,
}
```